After remarrying, a client had her lawyer update her will and trust. Her advisor suspects that some accounts still name the old beneficiaries or were never retitled, and checking every account against the legal documents is slow.

Anthropic built the Estate and tax brief skill for this kind of check. It is part of the Claude for Financial Advisors plugin, which bundles connectors to an advisor's systems with skills for specific tasks in the advisor's day.

The skill checks a client's estate plan against actual account titling and beneficiaries, and it looks back at the prior year's taxes. It can also create CRM follow-up tasks. The purpose is to make mismatches surface for the advisor to review, so an account still listing a former beneficiary would come to his attention as something to examine.